**Q: So every ecosystem test project in the Anthropic TypeScript SDK repo writes its own set of SDK calls to test, yes?**

No, the calls are shared. `shared/cases.ts` holds the SDK calls that every project runs. They throw on failure and use only web-standard globals. A second file, `shared/type-tests.ts`, holds the `@ts-expect-error` checks that every project compiles.

A project's own files do much less. They register the shared cases with the project's test runner or harness, and they add whatever is specific to that project, such as module resolution, runtime-specific uploads or extra compiler flags.